**Q: Does testing an MCP TypeScript SDK v2 server always mean spawning it as a subprocess?**

No. In-process tests, which need no subprocess, are among the patterns covered in the SDK's testing documentation at `https://ts.sdk.modelcontextprotocol.io/v2/testing.md`. The example self-check script in the SDK v2 guide of Anthropic's mcp-builder skill does use a child process: it launches `node dist/index.js` through `StdioClientTransport` and calls the tools as a client. That guide points to the testing page for further patterns beyond its own script, in-process testing included.